Two kinds of secrets were removed from process environments in Claude Code 2.1.325. The passphrase of the mTLS client key is no longer present for local git commands, ripgrep or the helper programs of the sandbox runtime. Claude Code's API keys and sign-in tokens are no longer present for the programs that the sandbox launches for itself, one of which is its network bridge.